A board game publisher's developer has been told that the company's Kubernetes nodes can't run any hardened container runtime. Before booking an afternoon for setup, he wants to know what must already be in place to run an agent that playtests rule changes.

Self-hosted Claude Managed Agents can run its sandboxes under `runc`, the standard container runtime, when nodes support neither gVisor nor Kata. Three prerequisites apply:

- **The cluster** is outside Google Kubernetes Engine (GKE) and, apart from the sandboxed runtime, meets the requirements for other clusters.
- **The nodes** are for sandboxes alone, with no other workloads on them.
- **The sandbox values file**, `cma-values.yaml`, has its `platform` set to `eks`, `aks`, or `generic`.

He should also weigh the risk: under `runc`, agents' commands share the node's kernel, and a kernel flaw can give an agent control of the node and all of its pods.